How can a developer try out interruption in Claude Managed Agents and confirm that it worked? One worked approach uses `span.model_request_start` as the trigger: as soon as that event shows up on the stream, the client fires off `user.interrupt`. It then keeps reading events until the session is idle, and finishes with a check through `sessions.retrieve()`. This trigger, drain and verify sequence is what the TypeScript reference example `interrupt.ts` implements.